`anthropic-review-broker-` starts the name of any Anthropic role that the `review` IAM role trusts in Enterprise Frontier Safeguards (beta) customer-owned storage on Amazon S3. The other six roles trust names starting with `anthropic-storage-broker-`. In both cases the calling role must live in Anthropic's AWS account `804820989669`, be in Anthropic's AWS organization, present your external ID, and use a source identity from the target role's permitted set. Each role's full policy is in your setup file.